**Briefing: Google Sheets Skills - Automations.app**

Google Sheets Skills - Automations.app is a plugin offered in the Claude marketplace. Its maker is Automations.app, and it is filed under the Databases category. The marketplace listing sums it up as "12 Google Sheets skills for formulas, QUERY, lookups, cleanup, pivots, dashboards, forecasts, validation, imports, audits, and read-only Sheets API planning."

*Developer status.* The developer tier shown for this plugin is Verified. In the Claude marketplace, Verified plugins come from developers whose identity Anthropic has verified, so the label is a statement about who the developer is.

*API work.* The last item in the listing's summary is Sheets API planning, and it is qualified as read-only. The skill named google-sheets-api-read-planning matches that item. According to the listing, it plans range reads through the Google Sheets API, and it helps debug authorized reporting in cases where values, formulas, or ranges differ.

*Forecasting work.* Forecasts also appear in the summary, and the skill named google-sheets-budget-forecasting addresses them. Its stated purpose is to build three kinds of model in Google Sheets: forecasting models, budget pacing models and scenario models. The listing describes these models as transparent.

These are two of the 12 skills that the listing counts. The first concerns reading data out of a spreadsheet through the API, while the second concerns models that are built inside Google Sheets.